**Using a Claude Code plugin straight from a git repository**

*My plugin is in a git repo, but I haven't set up a marketplace. Can people still use it, and how do they stay current?*

They can, in either of two ways. One is to clone the repository and load the checkout, for example for a single session:

```bash
claude --plugin-dir ./deploy-helper
```

The other is to start Claude Code from their shell with the `--plugin-url` flag pointed at a `.zip` that you attach to a release.

Staying current is manual in both cases. To get your next version, they pull the repository or download the `.zip` again. If you'd like users to install by name and update with a command, publish through your own marketplace, a `.claude-plugin/marketplace.json` catalog that lists the plugin.